**Per-message effort: three causes of a 400**

Per-message effort, the Claude API beta that changes effort with a `system` message in `messages`, has three documented reasons for returning a 400 error:

1. The request lacks the beta header `mid-conversation-output-config-2026-07-01`.
2. The chosen model, Claude Fable 5 for instance, has no support for the feature.
3. Thinking is off on Claude Opus 5, Claude Haiku 5.5 or Claude Sonnet 5.5.

The third cause means `thinking: {"type": "disabled"}` for Claude Opus 5 and Claude Haiku 5.5, and `thinking: {"type": "between_tools"}` for Claude Sonnet 5.5.